**Wildcards and capitalization in MCP URL rules**

Quick one: can the URL rules in Claude Code's MCP allowlist use wildcards, and do I need to worry about upper versus lower case?

Yes to wildcards. A `serverUrl` entry, which identifies a remote HTTP or SSE server in `allowedMcpServers` or `deniedMcpServers`, accepts `*`, and `*` can even stand in for the entire scheme, as in `*://mcp.example.com/*`.

Case depends on the part of the URL. Claude Code matches hostnames without regard to case and ignores a trailing FQDN dot, so this entry matches `https://mcp.example.com/api`:

```json
{ "serverUrl": "https://Mcp.Example.com/*" }
```

Paths are different: they remain case-sensitive, so any path you write in a pattern needs the same capitalization as the path in the server's URL.